A developer who wants to merge GPL-covered code with code under version 3 of the GNU Affero General Public License may link or combine the two into one work and convey it. In that combined work, the GPL still governs the GPL-covered part, while the requirements about interaction through a network in section 13 of the Affero license bind the combination as such. The permission holds notwithstanding any other GPL provision and is granted by section 13 of the GNU General Public License v3.0, reproduced in THIRD_PARTY_NOTICES.md of anthropics/skills for FFmpeg 7.0.2.